CEF (Chromium Embedded Framework) is the browser in which camera mode of the Zoom Apps Layers API runs, whereas immersive mode runs in a standard WebView. CEF has an initialization delay, and the Zoom plugin's camera mode example warns that drawing too early fails silently. Its quick start starts camera mode and then draws inside an `onRenderedAppOpened` listener so that CEF has initialized first; `rtWidth` and `rtHeight` are the virtual camera frame size.

```javascript
await zoomSdk.runRenderingContext({ view: 'camera' });

zoomSdk.addEventListener('onRenderedAppOpened', async () => {
  await zoomSdk.drawWebView({
    x: 0, y: 0,
    width: rtWidth, height: rtHeight,
    zIndex: 3
  });
});
```